**I cached a prefix with the default lifetime on the Claude API, then changed my code to send `"ttl": "1h"`. The next request read the old entry, so it's good for an hour now, right?**

No. A request that reads a prompt cache entry cached with a 5-minute TTL (time to live) restarts that entry's 5-minute lifetime, even if the request now sets `"ttl": "1h"` in `cache_control`. The read does refresh the entry, but the restarted clock runs for 5 minutes.

Keep this in mind when you switch durations on live traffic. After such a read, plan as though you have 5 minutes of cache lifetime on that entry, whatever `ttl` value the reading request carried.